**Q: Where are the Cobrowse key and secret in Zoom?**

They are in Zoom Workplace. According to the Cobrowse SDK get-started guide in the Zoom plugin from Anthropic's knowledge-work-plugins repository, you open **Advanced** → **Zoom CPaaS** → **Manage**, click **Build App**, and then locate the **SDK Key** and **SDK Secret**. Getting these credentials is the first of the guide's four steps for integrating the Zoom Cobrowse SDK, which provides collaborative browsing on a website. In the guide's example code, the SDK Key goes into the token payload as `app_key` and into the customer page as `sdkKey`, while the SDK Secret is used on your token server to sign the JWTs.